A ceramics teacher's HubSpot plan turns out to be too basic for queuing social posts, yet her captions and images are finished and she doesn't want to schedule each one by hand.

HubSpot social staging needs Marketing Hub Professional or higher. For users without it, the canva-creator skill in Anthropic's small-business plugin tells Claude to export a scheduling CSV that can be imported into Buffer, Later or another scheduler. The file uses these column headers, shown with the skill's example row:

```
Date,Time,Channel,Caption,ImageURL,Status
2026-06-03,10:00 AM CDT,Instagram,"Summer Sale: 30% off candles ☀️ ...",https://canva.com/export/...,Scheduled
```

Claude then tells the user, "I've prepared a scheduling CSV since your HubSpot plan doesn't include social staging. You can import this into Buffer or Later," followed by the file path. The teacher imports that file into whichever scheduler she prefers.